While building a chess-coaching bot, Noor keeps a notebook of guesses about the instructions Claude Sonnet 5.5 is given when she chats with it in the Claude app on her phone. She wants to compare them with the system prompt she is writing for her own bot.

The notebook is unnecessary, because the text is published. The system prompt that Claude Sonnet 5.5 uses on claude.ai and the Claude apps is available in the system-prompts part of the Claude Platform release notes:

https://platform.claude.com/docs/en/release-notes/system-prompts/claude-sonnet-5-5

Two limits apply. The page describes the prompt for claude.ai and the Claude apps, and it belongs to Claude Sonnet 5.5 specifically, as the end of the address shows. For help wording her own bot's prompt, Noor can also read "Prompting Claude Sonnet 5.5", which covers behavioral differences and prompting patterns specific to that model.